**Connections used by Claude Tag scheduled jobs**

A scheduled job in Claude Tag is a routine, meaning standing work that Claude runs for a Slack channel on a schedule. It runs with that channel's connections, exactly as an interactive request typed in the channel would. GitHub follows the same rule: when a scheduled job touches a github.com repository, it uses the GitHub connection that your admin already set up for interactive work.